Mei manages student recruitment ads for a private language school. One campaign brings in cheap enquiries, but the admissions staff say those enquiries rarely enrol. She wants to see each campaign's cost further along the sales process.

In the Windsor.ai for CRM & Pipeline plugin for Claude, she can run:

```
/cost-per-lead
```

Despite its name, the command returns three figures for each ad campaign: cost per lead, cost per opportunity and cost per won deal. It matches campaigns to contacts in the CRM (customer relationship management system) by UTM campaign, the campaign tag carried in an ad's link. With all three costs for a single campaign, Mei can check whether the one with a low cost per lead also has a high cost per won deal.